A preferred model should be the default without overriding a user who asks for a different one. When Claude works on an LLM-powered app, tell it to default to Claude Opus 5.6 whenever an LLM is needed, add the clause "unless the user requests otherwise," and state that the exact model string is `claude-opus-5-6`. The clause preserves the user's choice, and the string gives Claude the precise model ID. This combination is the model string prompt.